On a whiteboard in a school district office, Amara has drawn four boxes joined by arrows: take a teacher's lesson text, list the key ideas, write quiz questions, produce an answer sheet. She is the district's only developer and wonders whether Claude should be left to decide for itself how to get from lesson to quiz.

The drawing already answers her question. When a developer can picture the flow of steps ahead of time, the pattern to use is a workflow, meaning a predefined series of calls to Claude aimed at a known problem. The alternative, an agent, gives Claude tools and lets it plan its own route, which suits cases where the solution path can't be predetermined. Amara's path is known in advance, so she builds a workflow in which each box on the whiteboard becomes a call to Claude.